Before pasting authentication settings for an observability platform into Claude's span export, five numbers are worth checking. No more than 20 headers fit, names stop at 128 bytes, values stop at 4,096 bytes, and the combined names and values stop at 16,384 bytes, so headers that are each within bounds can still exceed the total. The URL has its own ceiling of 2,048 characters. These are the request header and endpoint URL limits of a single Claude API OpenTelemetry destination.